**Compaction summaries can hold task state**

A compaction summary, the text written when the Claude API's beta `compact_20260112` context edit replaces older turns, can record progress as well as facts. In the Claude Cookbook demo of March 20, 2026, the summary opened with a task overview describing a three-phase comparative review of model organisms for aging research. It marked Batch 1 as done and Batch 2 as in progress, and for the second batch it stated "FILES HAVE BEEN READ, NOTE NOT YET RECORDED."